**`ANTHROPIC_API_KEY` in `cma-server-admin` commands**

`ANTHROPIC_API_KEY` holds the server API key when you run `cma-server-admin`, the admin CLI of self-hosted Claude Managed Agents. The value is piped to the CLI, and the flag `-key-file -` accepts it from the pipe. Creating an environment key looks like this:

```bash
echo "$ANTHROPIC_API_KEY" | ./cma-server-admin mint-key \
  -base-url http://127.0.0.1:8400 -env env_01595EKxaaTTGwwY3kyXdtbs -key-file -
```

`mint-key` prints the new environment key. The ID and the expiry of that key are printed as well, on standard error.